Elena teaches an evening programming course and plans a session on extending Claude Code. Her students learn best from code that already runs, and she also wants a way for them to check their work. She needs to know how much material a toolkit would supply before building a lesson around it.

The claude.com marketplace listing for the Plugin Developer Toolkit (plugin-dev), a toolkit for building Claude Code plugins, gives three figures. It includes 12+ working examples, 6 validation scripts that the listing describes as production-ready, and approximately 21,000 words of documentation.

For Elena's class, the examples give students something to study, the validation scripts serve the checking step, and the documentation is the reading. The toolkit's 7 skills cover topics such as hooks, MCP server integration, slash commands, agents and skill authoring.